**I'm writing a parser for the plugin marketplace repository validation response. What shape should I expect on a 200?**

Validate Plugin Marketplace Repository (`POST /v1/organizations/plugin_marketplaces/validate_repository`, Plugins API, Claude Enterprise only) returns a report like this example, where the message strings are placeholders:

```json
{
  "commit_sha": "9fceb02d0ae598e95dc970b74767f19372d61af8",
  "manifest_error": "manifest_error",
  "manifest_error_code": "marketplace_sync_manifest_not_found",
  "plugin_errors": [
    {
      "error": "error",
      "error_code": "marketplace_sync_plugin_missing_manifest",
      "name": "name"
    }
  ],
  "plugin_warnings": [
    {
      "name": "name",
      "warnings": [
        {
          "error_code": "marketplace_sync_zipball_symlink_dangling",
          "message": "message"
        }
      ]
    }
  ],
  "ref": "main",
  "total_plugin_count": 0,
  "type": "plugin_marketplace_validation_report",
  "valid": false
}
```

Note the nesting difference. Each `plugin_errors` entry holds `name`, `error` and `error_code` directly, while each `plugin_warnings` entry holds `name` and a `warnings` list whose items carry `message` and `error_code`. A 200 can have `valid: false`, as this one does.